A market analysis agent pulls dozens of price tables through tool calls during a long run, and older results get cleared from the conversation as it goes. On Claude Opus 5.5 the agent's notes held the key figures by the time the tables vanished. On Claude Opus 5.6, the final report sometimes lacks numbers from early lookups.

The clearing is done by context editing, a beta feature that can remove old tool results from a conversation. The two models are treated differently just before that happens. Claude Opus 5.5 gets a warning first. Claude Opus 5.6 gets none, so an agent that depended on the warning as its cue to save has lost that cue.

The developer should check that the agent saves the results it needs in time on Claude Opus 5.6. For this agent, the important prices have to be recorded while the tables are still in the conversation.